The LegalZoom plugin is a listing in the Claude plugin marketplace that offers AI-powered legal assistance for both business and personal needs. It pairs two kinds of help. One is contract review carried out by AI, and the other is consultation with a licensed attorney. The listing sums up the plugin as "AI-powered business legal assistance with contract review and attorney consultation."